**Q: Why does the Claude Code diff pane work for the repo I launched in but say `Diff unavailable` for one I added later?**

The `diff` mod reads the two in different ways. It runs git itself only in the repository the session started in, because git obeys a repository's own settings, and those settings can start other programs.

Any other repository is read through `$.vcs.diff`, which refuses some of them. One example is a repository that you haven't trusted, if its settings are unusual or commands run in a sandbox. When the read is refused, the pane says `Diff unavailable` and gives the reason, so the text beside that message tells you why yours was turned down.